An operations analyst is browsing integrations for her company's AI assistant and finds one from a vendor she has heard engineers mention but has never used. Before raising it with her manager, she wants to know what the vendor actually does.

The vendor is WorkOS, and its Claude marketplace listing describes it as "the enterprise-identity platform trusted by leading AI and SaaS companies for SSO, Directory Sync, AuthKit user management, RBAC, FGA, Vault, and audit logging." SSO stands for single sign-on, and RBAC covers roles, permissions and groups. The statement about who trusts WorkOS is the listing's own claim, so she should attribute it that way. The listing says the WorkOS connector brings that control surface into Claude, where a person can manage a WorkOS workspace in plain language.